MCP SEP-2243, the Model Context Protocol proposal created 2026-02-04 that exposes request fields as HTTP headers on the Streamable HTTP transport, sets two rules about access. First, header values that imply access to specific resources, such as tenant IDs or region names, MUST be independently verified against the authenticated user's permissions before access to those resources is granted. Second, header values MUST NOT be the sole basis for granting elevated privileges without server-side enforcement of rate limits and quotas. The SEP is Final and records the design as accepted; the current MCP specification is authoritative.